Developers in Marcus's group want quicker responses from Claude Opus 4.6 in Claude Code. Marcus looks after the group's monitoring dashboards, and he wants to see in the telemetry when the quicker option is in use. His fallback has been asking people in chat.

Two Claude Code releases apply. Version 2.1.36 (February 7, 2026) made fast mode available for Opus 4.6. Version 2.1.41 (February 13, 2026) then added a `speed` attribute to OTel (OpenTelemetry) events and trace spans for fast mode visibility. Marcus can group or filter his events and spans by `speed` instead of polling the team. The versions matter: fast mode for Opus 4.6 arrived six days before the attribute did, so a developer on a release from 2.1.36 up to 2.1.39 needs 2.1.41 or later for `speed` to appear.